**Q: Our AWS backend is built around the Converse API. Can we reach Claude Haiku 4.5 that way, or do we have to switch to the main Bedrock offering?**

You can keep Converse. Claude Haiku 4.5 is offered on Amazon Bedrock's `bedrock-runtime` endpoint, which is the endpoint that provides both the InvokeModel API and the Converse API. Anthropic lists that endpoint as its own platform for the model, alongside the main Amazon Bedrock offering, so either route gets you to Haiku 4.5. Model IDs on `bedrock-runtime` follow Bedrock's own style, and the one for this model is `global.anthropic.claude-haiku-4-5-20251001-v1:0`. Haiku 4.5 is a legacy model that remains available, and Anthropic suggests considering a migration to Claude Haiku 5.5, the current Haiku model.